`user_ids[]` compares its values only with a session's owning `user` on the Compliance API remote session list, which is available to Claude Enterprise organizations. Agent-owned sessions have no owning user, so setting the filter removes all of them from the results, agent-owned Claude Tag sessions included. The IDs to pass come from the List organization users endpoint. Listing organization-wide, with the filter left off, needs no such lookup.